**Grading consumes tokens as well**

Each time a model scores a Claude app's response, it reads input and writes output of its own, so an estimate that tallies only the app's call comes out too low. Cases also differ in size, which a single average hides. Both problems are handled by the tokens-per-case figure: app plus judge input and output, taken from measured pilot rows and shown in `min / median / max` form.